Farid is building a book-club app in React and needs a wall of faces that updates as members switch cameras on and off. The `VideoGrid` component in the Zoom plugin's video-rendering guide for the Zoom Video SDK for Web keeps such a list. It starts with everyone whose video is already on, then follows the `peer-video-state-change` event:

```typescript
setParticipants(client.getAllUser().filter(p => p.bVideoOn));

client.on('peer-video-state-change', handleVideoChange);

return () => {
  client.off('peer-video-state-change', handleVideoChange);
};
```

In `handleVideoChange`, a payload whose action is `'Start'` adds the user returned by `client.getUser(payload.userId)`, provided that user is not already in the list. Any other action filters that user out. When the effect is cleaned up, `client.off` removes the subscription.